Not every early ending needs action in a streaming loop over `client.beta.messages.toolRunner` in the Claude TypeScript SDK. A text-only answer that hits `max_tokens` simply comes back from the runner in truncated form. A declined request and output that never fit its schema are different, and your code should halt on both. They appear as a turn's `stop_reason` of `refusal` or `schema_enforcement_failed`.

```typescript
for await (const messageStream of runner) {
  const message = await messageStream.finalMessage();
  const reason = message.stop_reason as string;
  if (reason === "refusal" || reason === "schema_enforcement_failed") break;
}
```